**Java SDK and Claude API 2026-10-21: which artifacts need bumping?**

We depend on `anthropic-java` plus `anthropic-java-foundry`. Which version moves us to the new API version, and can the Foundry artifact wait until later?

**Answer:** Upgrade both at once. The first Java release to use Claude API version `2026-10-21` is 3.0.0 of `com.anthropic:anthropic-java`. These companion artifacts have a 3.0.0 release that goes with it:

- `anthropic-java-bedrock`
- `anthropic-java-vertex`
- `anthropic-java-aws`
- `anthropic-java-foundry`
- `anthropic-java-google-cloud`
- `anthropic-java-mcp`

Any of them that your project uses should move to 3.0.0 in the same upgrade as the core artifact. In your case, set both `anthropic-java` and `anthropic-java-foundry` to 3.0.0, then test against `2026-10-21` before release.